**What does the Finance plugin for Claude Cowork cover?**

*New to Cowork. I saw something called a Finance plugin. Is that just for auditors?*

It is broader than audit work. The Finance plugin for Claude Cowork covers finance and accounting workflows that range from journal entries and reconciliation to financial statements and variance analysis. It helps speed up audit prep and month-end close, and it helps keep your books clean. The plugin ships with ready-made skills, including `/sox-testing` and other close and compliance skills, which serve as a starting point for that work. If your admin manages plugins, the Finance plugin may not be available to you yet.